Anthropic's Compliance API can't backfill what it missed while it was disabled. Activity and transcripts that aren't captured while the API is off can't be recovered later. Turning the API back on resumes Activity Feed recording and, for Claude Enterprise organizations, local session transcript capture, but only from that moment forward. The period during which the API was off remains a permanent gap in those two kinds of data.